Class bookings, glaze stock and kiln status are the only three tools a pottery studio's assistant will ever have. The kiln controller is sometimes still booting when a chat opens, so the code assembles the tool list afresh each turn from whatever responds.

On Claude Fable 5.2 that shifting list breaks preserved thinking, in which the Claude API checks replayed `thinking` blocks against the `tools`, system prompt and messages that produced them.

A small fixed set should be declared whole. Build the full `tools` array before the first request, set `defer_loading: true` on the kiln tool because it may not be ready, store the array as sent, and replay it on every request. Keep at least one tool, here bookings, non-deferred from the first request: deferring all of them can get a 400. If the request includes the tool search tool, leave the kiln tool out until it is available.